One year separates the launch of a certain Haiku model from the earliest date on which Anthropic may retire it: the model came out on October 15, 2025, and retirement will not come sooner than October 15, 2026. Developers can still use it, and Claude Platform labels it both active and legacy, written as Active (legacy). The model with these dates is Claude Haiku 4.5.